A Claude Code conversation can open with a project's structure, coding standards and preferred workflows already loaded, before the developer types anything about them. This happens because one special configuration file is made part of Claude's system prompt in each conversation. Anthropic's guide of November 25, 2025 describes that file, which holds persistent context specific to the project, and its name is CLAUDE.md.